A platform engineer gives each agent command its own list of reachable hosts and traces every blocked action back to the command that caused it. Before moving to the container-based option on Windows, he asks two things: do those features survive, and could a command ever run with looser rules than he wrote?

In the experimental MXC backend of the Anthropic Sandbox Runtime (srt), commands start with `spawnSandboxed()`. It takes the same `commandId` and `commandText` as the options of `wrapWithSandboxArgv()`, so per-command network lists and violation attribution work as they do on the other backends.

On the second question, each call first checks its own policy with MXC's probe. If the host cannot enforce all of that policy, the call throws `backend_unsupported`. Nothing falls back to a weaker policy or to srt-win, the default Windows backend, so his code should handle the error for each call.